**Q: I brainstormed messily with Claude before it produced my deck. If I share the deck with my team, will they see all that back-and-forth?**

They won't. A shared Claude artifact, such as your deck, lives on a page that Claude hosts. Everyone you share it with opens that same page, where they see the artifact and its comments but not your conversation with Claude.

Your brainstorming in the chat stays out of their view. Comments are visible to the people who open the page, so look over any you've left on the deck before you share it.